Piers MacDonald, CTO at the EDI platform Orderful, explained in Anthropic's November 2026 Claude Tag guide for startups why his company trusts Claude Tag's data output: "We trust the output because a semantic layer constrains the SQL, CI gates the builds, and there's a process for agreeing on definitions. Without those, you get confident-looking wrong answers." A semantic layer encodes agreed definitions and metrics. MacDonald added that connecting Claude Tag took under 30 minutes once those guardrails were in place.